To get an immediate drop in workload without much risk, a startup can hand its first AI agents tasks that people are already supervising and where an automation mistake would not cause serious trouble. Humans keep verifying the results while the agents take on the labor. This is the starting point that Anthropic suggested for agentic initiatives in "Building AI agents for startups", its article dated November 3, 2025.